The Go backend of a ski resort app lets Claude check snow depth on a given slope, and its developer wants Claude to know that the slope name is mandatory without hand-writing a JSON description of the input. The Claude API Go SDK's tool runner, `BetaToolRunner` (beta, in the `toolrunner` package), covers this. It is an automatic tool use loop, and it generates each tool's input schema from the `jsonschema` tags on a Go struct.

```go
type SnowInput struct {
    Slope string `json:"slope" jsonschema:"required,description=The slope name"`
}

snowTool, err := toolrunner.NewBetaToolFromJSONSchema(
    "get_snow_depth",
    "Get snow depth for a slope",
    func(ctx context.Context, input SnowInput) (anthropic.BetaToolResultBlockParamContentUnion, error) {
        return anthropic.BetaToolResultBlockParamContentUnion{
            OfText: &anthropic.BetaTextBlockParam{Text: fmt.Sprintf("%s: 80 cm", input.Slope)},
        }, nil
    },
)
```

The tag's `required` and `description` parts feed the schema, and the handler receives a typed `SnowInput`. The tool then goes into the `[]anthropic.BetaTool` slice given to `client.Beta.Messages.NewToolRunner`.